**A brief 503 after revoking the old key**

Seeing `/readyz` return 503 for a short time on a VM that hosts Claude Code's self-hosted Agent Proxy can be part of a planned key replacement. It can occur while the proxy changes over to the newly installed key, which it normally does on its own, with no restart needed. The changeover follows revocation of the old Agent Proxy key, an action taken under Organization settings > Cloud environments (claude.ai/admin-settings/cloud-environments).